A research assistant for chemistry teachers continues long answers across several requests. A backup model covers declined first requests, yet when a continuation request is declined, no backup appears. The developer suspects a configuration bug.

This is expected when server-side fallback, set through `fallbacks`, is combined with Resumable Messages (beta, header `resumption-2026-10-08`). A resuming request, one that continues a paused turn, does not fall back. If Claude refuses it, the assistant should start the turn again.

One case may offer another route. If the turn paused at `pause_turn`, a retry on another model might be possible. Check `stop_details.resumption`: when its type is `available_on_other_model`, resend within 5 minutes with the token in `resumption.token`, with `model` set to one that a fallback credit retry allows, and without `fallbacks`.